Whether a service runs on Node.js, Deno or Bun, the same library gives its TypeScript or JavaScript code access to the Claude API. Each runtime has a floor: Bun 1.0, Deno v1.28.0 and Node.js 20 LTS. For Node.js, a version that has reached end of life (EOL) does not count as supported. Typed projects need TypeScript 5.0 or newer. The library is the Anthropic TypeScript SDK, and running `npm install @anthropic-ai/sdk` brings it into the project.